# Troubleshooting Claude Code's PowerShell tool

These entries cover the PowerShell tool, the preview feature through which Claude runs PowerShell commands natively in Claude Code.

## A search shows `Error: Exit code 1`

If a `grep` or `rg` search that matched nothing shows this message, the search didn't fail and you don't need to act. The error can appear when the search is one part of a longer command. When `rg` exits with code 1, `rg foo | Out-Null` shows the error and `rg foo` doesn't.

The tool can treat exit code 1 as a normal result from `grep`, `rg`, `egrep`, `fgrep`, `findstr`, and `git grep`, which use it to report no matches. It can do the same for `git diff`, where the code means the files differ. Skills are the exception: in a skill with `shell: powershell`, a command that shows the error counts as failed.

## The directory changed back after a command

By default, when a foreground PowerShell command in the main session ends outside your working directories, Claude Code resets to the project directory. For a reset after each command, set `CLAUDE_BASH_MAINTAIN_PROJECT_WORKING_DIR=1`.

## A `.ps1` script is blocked on a managed Windows machine

Claude Code starts PowerShell with `-ExecutionPolicy Bypass` at process scope only. That is enough for scripts and module imports on a default Windows install, and it leaves the machine's policy unchanged. It doesn't override Group Policy `MachinePolicy` or `UserPolicy`, so an enterprise policy still applies. Also check whether `CLAUDE_CODE_POWERSHELL_RESPECT_EXECUTION_POLICY=1` is set, since it makes Claude Code follow the machine's effective execution policy instead of using the bypass.